**Practice problems: a Docker Compose return from 0.20.0 to 0.17.0**

The setup for all four problems is a Docker Compose stack of self-hosted Claude Managed Agents. It runs 0.20.0, and its operator wants to redeploy 0.17.0 on the migrated database.

**Problem 1.** One agent has a session advisor. What must happen to it, and when?

*Answer.* The advisor has to be removed from the agent while 0.20.0 is still running. The old release can't start sessions for an agent that has one.

**Problem 2.** The operator's shell has `ANTHROPIC_API_KEY` exported. The stack uses an egress Compose file, an override file and a custom project name. How is the terminal prepared?

*Answer.* Clear the three Anthropic variables, or Compose hands their values to the server, which uses them for model calls:

```bash
unset ANTHROPIC_BASE_URL ANTHROPIC_API_KEY ANTHROPIC_AUTH_TOKEN
export COMPOSE_FILE=docker-compose.yml:docker-compose.override.yml:docker-compose.egress.yml
```

`COMPOSE_FILE` lists every file, the base and override files included. The project name is exported as `COMPOSE_PROJECT_NAME`.

**Problem 3.** Why is idle cleanup a risk for this target release?

*Answer.* Idle cleanup deletes the `/workspace` files of a session that has sat idle for a set time. On 0.17.x or earlier it can delete files that are still needed, and the same is true after any restore.

**Problem 4.** `docker compose up --build -d` fails in the old Compose directory. What comes next?

*Answer.* Run `docker compose logs`. If the output contains `cannot downgrade`, stop redeploying and restore the database backup instead. On Kubernetes the same message would appear in the migration job's log, and the operator would wait for Helm to fail before restoring.